By default, Claude Code gives every request attempt 600000 milliseconds to receive response headers from the API, whether the request comes from the main loop or from a subagent. A response that has already sent its headers may keep streaming past that point, because the clock covers only the wait for headers. To change the wait from the Python Agent SDK, set the `API_TIMEOUT_MS` environment variable in the `env` dictionary.

```python
from claude_agent_sdk import ClaudeAgentOptions

# Wait at most two minutes for headers on each attempt
options = ClaudeAgentOptions(
    env={"API_TIMEOUT_MS": "120000"},
)
```